An alert that names a command, an import of an SDK helper package, or a script that calls a command may carry an outdated name if it was written for self-hosted Claude Managed Agents 0.15.0 or earlier. Those releases used `cma-onprem`. As part of the upgrade, edit each such reference so that it uses the name from the releases after 0.15.0, which is `cma-server`.